`digest` is a Helm value to leave unset under `gateway.image` and `tunnel.client.image` when you have simply copied the Claude Enterprise MCP tunnel stack images to a private registry. With `repository` alone, the chart's digests apply. Images that you built for a forward proxy are the one exception, and they take both keys, as shown here for `gateway.image`:

```yaml
gateway:
  image:
    repository: <your proxy image repository>
    digest: <digest of the image you built>
```